**We reviewed one commit of a plugin marketplace repo and I'd like the team to stay on it. How do I stop Claude Code's auto-updates from moving us forward?**

Set the marketplace source's `ref` to the full SHA of the commit you reviewed. This works for `github` and `git` marketplace sources, and it keeps both refreshes and auto-updates on that commit:

```json
{ "source": "github", "repo": "acme-corp/plugins", "ref": "a1b2c3d4e5f6a7b8c9d0e1f2a3b4c5d6e7f8a9b0" }
```

Order matters for the rollout. Update Claude Code on every machine before you pin, since versions earlier than v2.1.324 can't load a marketplace pinned to a SHA. A SHA is also refused for marketplaces with a reserved name, such as `claude-plugins-official`. One gap remains after pinning: a plugin entry with its own remote source can still update, so it needs its own pin.